Ingrid compares answer quality across delegated jobs and labels each one with the model that was asked for. A colleague points out that their setup overrides model choices, so her labels may be wrong.

The field to record is `resolvedModel` on `AgentOutput`, the result of the TypeScript Agent SDK's `Agent` tool. On the `"completed"` variant, it names the model the subagent started on, which can differ from the requested `model` input when `availableModels` or another override applies. The field requires Claude Code v2.1.174 or later. On `"async_launched"` (a background task), it names the model in use when the task moved to the background, a behavior that requires Claude Code v2.1.212 or later.

```typescript
import type { AgentOutput } from "@anthropic-ai/claude-agent-sdk/sdk-tools";

function modelLabel(out: AgentOutput): string {
  if (out.status === "remote_launched") return "unknown";
  return out.resolvedModel ?? "unknown";
}
```

The field is optional, and `"remote_launched"` results lack it.